A mid-stream refusal on Claude Platform is billed. When a safety classifier stops a response partway through a stream, the charge covers the input along with the output generated up to that point. This rule describes a refusal that arrives after some output has been produced, and pricing for a refusal before any output is treated as a separate case.